The report style guide of Anthropic's clinical-trial-forecast skill orders content by importance. Every section and subsection leads with the finding that most changes the decision, follows with the evidence, and ends with the caveats. A paragraph that could be removed without losing a decision-relevant fact is removed. The bottom line comes first and must stand alone, so it carries about 20% more detail than a bare bullet: the recommendation or risk, the key numbers and conditions behind it, and the confidence.